`/law-student:cold-call-prep`, a skill in the Law Student plugin of Anthropic's anthropics/claude-for-legal repository, covers the situation where Claude doesn't know a case well. The instruction is to say so, using this wording: "I don't have a reliable read on this case — paste the text or casebook treatment and I can work from that. Otherwise my questions are educated guesses." The message admits the gap, asks for the material, and warns about the quality of questions predicted without it.